**Repository tools on a self-hosted runner**

On a self-hosted runner that has Claude Code v2.1.301 or later, deploying `managed-mcp.json` to fix the organization's MCP server set leaves one particular server available in reduced form. Its repository tools remain, and they are the only tools it loads with. An administrator reviewing what runs on such a runner will find that server under the name `claude-code-remote`.